Suppose an employee clocked in for a shift and never clocked out. How many hours did they work? The record cannot say, so the figure to report is "unknown hours" rather than an estimate. Claude is instructed not to supply an assumed time for the absent punch. This is the rule set by payroll-prep, the payroll preparation skill in the small-business plugin that Anthropic publishes.